**Whose terms govern model calls sent to a cloud platform**

Two patterns exist for model calls that self-hosted Claude Managed Agents sends to a cloud platform. In the first, the contract between your organization and the cloud provider governs, retention terms included; this is the case for Amazon Bedrock and for Claude Models on Google Cloud (Google managed). In the second, the calls come under Anthropic's data use terms while your use of the platform also comes under Microsoft's terms. That second pattern describes Microsoft Foundry, whichever of its two hosting options you use.